Create with Claude, the option in claude.ai and the Claude desktop app that builds a plugin from a conversation, produces a plugin that lives on your account. If you later decide the plugin belongs in Anthropic's directory, return to the conversation in which Claude built it and get the plugin's files there. From that point you use the normal plugin submission route for the directory. The files are needed because the directory reads plugins from GitHub, and an account-only plugin isn't stored there.